A market-research assistant on the Claude API lets analysts add comments while it works. Its code always appends the comment as a text block after the last `tool_result` block in the user message that returns tool output. The developer is now adding server tools and programmatic tool calling, and wonders whether that habit still works.

It doesn't in two cases. The user message with the tool results must contain only `tool_result` blocks when Claude's turn also called a server tool that has no result yet. The same restriction applies when the turn used programmatic tool calling.

In either case, send the tool results with nothing beside them, hold the analyst's comment, and add it to the next user message. Outside those two cases, the text block after the last `tool_result` remains the right place, added before the message is first sent.